The print-safety rules for the Word path of the `k12-lesson-plan-creation` skill (anthropics/k12-teacher-skills), where `lesson.json` is rendered into Word documents, forbid markdown pipe tables; `table` or `data_table` blocks are used instead. Number lines use the `number_line` block, not a digit string. Anything the teacher displays lives in the lesson plan's Materials and phase script, and a student page carries only what is printed on it.

```
{type: table|data_table, headers[]?, rows[[]]}
{type: number_line, min, max, ticks?, marks[]?}
```